**How to build a prospect list with the Enrichley plugin for Claude**

Enrichley is a Claude marketplace plugin for B2B (business-to-business) leads, and it is operated in plain language.

1. **Start with companies.** Enrichley advises making the company list precise before anything else, so that money spent on enrichment and effort spent on outreach are directed at prospects that fit.
2. **Supply one customer website.** Enrichley says that its Company Lookalike feature analyzes what the business behind the site actually does, then finds and scores similar companies, going beyond keyword filters and broad industry labels. Its tools include `enrichley_create_company_lookalike_discovery` and `enrichley_preview_company_lookalike`.
3. **Preview.** Previews within the free allowance cost nothing. For paid previews there is a confirmation tool, `enrichley_confirm_paid_company_lookalike_preview`.
4. **Check the quote.** Quotes are free. Review the quantity and the maximum credits, then confirm; this happens before any paid search or enrichment run. Company Lookalike has the pair `enrichley_prepare_company_lookalike_run` and `enrichley_run_company_lookalike`.
5. **Move on to people.** People Search has a parallel set of tools: `enrichley_create_people_search_discovery`, `enrichley_preview_people_search`, `enrichley_confirm_paid_people_search_preview`, `enrichley_prepare_people_search_run` and `enrichley_run_people_search`.
6. **Find work emails.** Email Finder's pair is `enrichley_prepare_email_finder_run` and `enrichley_run_email_finder`.
7. **Collect the result.** Completed prospect lists are downloaded from Enrichley.